**A conversation about budgets and silence in Claude Managed Agents**

*Priya was reviewing the supervisor process that Tom had written for their Claude Managed Agents sessions.*

**Tom:** When a session hits its budget cap, I send `user.interrupt` to shut things down, then wait for it to appear on the stream.

**Priya:** You will wait indefinitely. While a session is paused at its budget, an interrupt is accepted and then ignored. It has no effect and the stream never shows it.

**Tom:** How do I recognize that pause?

**Priya:** The session emits `session.status_idle`, and its `stop_reason` says why. You also get `session.thread_status_idle` from the primary thread.

**Tom:** We run one agent per session, so I dropped the thread events.

**Priya:** A single-agent session's primary thread still emits that one when it pauses at the budget. For the spending itself, read `session.usage`, which is a snapshot of cumulative usage and tracked list cost.

**Tom:** And if an operator removes the budget? I overwrite my cached session with whatever `session.updated` delivers.

**Priya:** That wipes out most of your cache. The event fires when an update changes one or more fields, and it holds just those fields. A removal arrives as `budget: null`. Merge the payload, and treat an explicit null differently from a missing key, which only means that the field did not change.

**Tom:** Last one. My supervisor sleeps until the next `session.status_idle`, since that is when the agent needs us.

**Priya:** Once you adopt async tools, that assumption fails. A tool call can be waiting on our client without any idle event, so the loop has to keep reading tool call events in the meantime.